Roughly 30 seconds without a snapshot is the point at which a device connected to a Claude desktop app over Bluetooth LE should consider the connection dead. Such a gap is meaningful because the app sends a keepalive every 10 seconds in addition to an update each time something changes. These messages are the heartbeat snapshots defined by the Hardware Buddy BLE Protocol, documented in REFERENCE.md of anthropics/claude-desktop-buddy.